**The 256 MiB read limit and self-declared `log`, `preview` or `sleep` in Claude Code scripts**

256 MiB is the line-range size above which a script's read is refused in Claude Code's Code Mode. The limit arrived in version 2.1.329 on November 19, 2026, because larger reads could consume gigabytes of memory. A script that defines its own `log`, `preview` or `sleep` used to be rejected as well, and that same release changed Code Mode to run it.